Three long jobs are running for Noor, a solo founder, and she flips back to her terminal every few minutes to see whether any has finished or is stuck waiting for her.

Claude Code can signal both moments. Version 2.1.198 (July 1, 2026) added background agent notifications in `claude agents`, the view that lists background sessions. A session that needed input or finished fired the `Notification` hook, with one of two values:

```
agent_needs_input
agent_completed
```

`agent_needs_input` marked a session waiting on the user, and `agent_completed` marked one that had finished. Noor can set up a `Notification` hook that reacts to these values, for instance treating the first as urgent and the second as something to read later. She then checks the terminal when the hook fires instead of polling it.